A backend developer is partway through a large refactor and has a side job that is clearly fenced off: rename a set of helper functions across one folder. She already has Cursor and Codex installed, and she wonders whether the Claude marketplace has something for passing a job like that to one of those other assistants.

The marketplace lists a plugin for this called Delegating to Agents. Its purpose is to hand bounded work, meaning a task with defined limits, to another AI agent CLI or TUI, that is, an agent run through a command-line interface or a text-based terminal interface. The listing names five such agents: Codex, Cursor, Pi, Claude Code and Hermes. Both of her tools are on that list. To get the plugin, she opens its marketplace page at claude.com/marketplace/plugins/delegating-to-agents and uses the Add to Claude link.